An engineer maintaining a network-security analysis tool wants to add Enterprise Frontier Safeguards (EFS), a beta offering on Claude Platform, but the company is already enrolled in several Anthropic arrangements and he doesn't know which ones clash.

The Cyber Verification Program is compatible: an organization can have it together with EFS. HIPAA readiness is a hard block, because any organization with that setting turned on can't get EFS. Beyond those two, some Anthropic access programs can't be combined with EFS. The way to settle it is to list the programs that each of the company's organizations uses and give that list to the Anthropic account team or to Anthropic support. He should also confirm that the organization he picks for EFS has HIPAA readiness off.